Diego builds internal tools for a logistics company. He wants Claude Code to query a shipment-tracking service that his team runs, and he tries to register it on his claude.ai account from the terminal. The command stops with a message containing `claude.ai connectors connect from Anthropic's servers`.

He ran `claude mcp add --web`, which adds a remote MCP (Model Context Protocol) server to a claude.ai account as a connector. A connector lives on the account and leaves the Claude Code configuration unchanged. When this message appears, the remedy is to add the server the other way, to the Claude Code configuration itself.

Diego therefore drops `--web` and runs `claude mcp add --transport http` for the shipment-tracking server. That form of the command also lets him set a scope, headers, or OAuth options, none of which `--web` accepts.